**Q: I keep hearing that role-based agent pipelines lose information as work moves along. Has anyone actually seen what that costs?**

Anthropic reports a case in its article "Building multi-agent systems: When and how to use them." It describes the failure mode as a "telephone game": when agents are split by problem type, they pass information back and forth, and each handoff degrades fidelity. In one experiment, agents were specialized by software development role, with a planner, an implementer, a tester and a reviewer. The subagents spent more tokens on coordination than on actual work. Anthropic says its advice to divide work by context emerged from observing failure modes of this kind.